A new hire at an accounting firm has a Claude account but was never added to the firm's expense software. Dmitri, who builds that software's connector, wonders whether to create an account on the spot when Claude vouches for her.

Enterprise Managed Auth, the auto-connect feature for Claude Team and Enterprise plans, allows this under one condition. A Claude-issued identity assertion is a signed JWT that names a current member of the issuer's Claude organization by the address of their Claude account. Dmitri's authorization server looks for that address among the members of the firm's workspace, which is the firm's tenant in his product.

When no member has the address, he has two choices. He can reject the request, or he can create the user, but only if the workspace has verified that address's domain with his service.